Kwame maintains a small web service. Early in a Claude Code conversation, Claude edited `config.py` directly with its file editing tools. Later, Claude ran a code formatter from the shell, and it reflowed that same file in a style Kwame doesn't want. He has heard that shell changes can't be undone and is about to fix the formatting by hand.

He can use `/rewind` here. After Claude has edited a file with its file editing tools in the conversation, `/rewind` also undoes what Bash commands do to that file afterward. Kwame runs `/rewind`, selects the prompt that triggered the formatter, and chooses **Restore code**.

The rule applies file by file. Any other file the formatter touched that Claude never edited with those tools isn't tracked and needs version control, such as Git.